An Anthropic access token for the Claude API can be obtained by handing over a SPIFFE identity token. That exchange is Workload Identity Federation (WIF). For a workload whose SPIFFE identity comes from Secrets Manager by Idira (the company previously named CyberArk), the identity token is a JWT-SVID, a JSON Web Token with a short lifetime, and the SPIFFE implementation that issues it is Secure Workload Access (SWA).